**Declining a directory without quitting Claude Code**

A user can decline to trust an added directory and, in most cases, still get a session, which simply starts without that directory. The way to do so is to answer No; Esc remains the choice that exits. This behavior of the startup trust prompt for `--add-dir` dates from Claude Code 2.1.336, before which a No ended in an exit.